Priya draws pixel animations and has built a small Bluetooth gadget that sits beside her Mac and reacts to her Claude sessions. She wants to send it a new set of GIFs without plugging in a cable.

The Claude desktop apps handle this through folder push, part of the Hardware Buddy BLE (Bluetooth Low Energy) protocol documented in REFERENCE.md of the anthropics/claude-desktop-buddy repository. The Hardware Buddy window has a drop target. When Priya drops a folder on it, the app streams the folder's flat contents to her paired device.

The transport is content-agnostic, so it doesn't care that her files are GIFs. Config blobs, firmware images or anything else travel the same way. The limit is size: everything in the folder must total under 1.8MB. Her firmware also has to accept the push by acknowledging the desktop's commands.